The review role of a Claude Enterprise Frontier Safeguards (EFS) Amazon S3 bucket is the IAM role through which Anthropic writes, reads and lists review cases, writes summaries and notices, and reads and lists the responses you store. It has no way to read a transcript, and it cannot write, change or delete your responses. Deletion is limited to sessions whose source identity is `anthropic-efs-review-removal`. Such a session can only list versions and permanently delete review cases, summaries and notices.